**Authentication option: None**

**None** is one of the **Authentication** choices for a Claude for Government connector, where Authentication selects how Claude proves who it is to the Model Context Protocol (MCP) server that the connector links to. This option is meant for a server that needs no sign-in. If the server asks for sign-in anyway, Claude Desktop lets each member sign in.